With Enterprise Frontier Safeguards (beta) on Claude Platform on AWS, reviewing Safety Cases is your team's job, so it matters that they reach the intended bucket. Compare two things before real requests flow: the bucket you chose under **Safety Case and Transcript storage**, and the bucket the Claude Console reports for that workspace. A different bucket, or no entry at all, calls for a message to your Anthropic account team first. The reported value is **Cases, transcripts**, found under **Data retention** after you select the workspace on the Workspaces page.